"Give AI the context and goals it needs" is part of AI Fluency for Scientists (beta) on Claude Academy. Its premise is that AIs tend to give generic answers unless they have context about your work. It shows what an AI needs to know to be helpful and how to make that context persist between sessions. Learners end with an AI that already knows their research, methods and goals, plus five experiments to try.